Every call from a subtitle-cleanup service began failing with a 400 error on the day its Go code was pointed at Claude Sonnet 5.6. On the earlier model, the service had switched reasoning off to keep things quick. The developer tried several effort levels and got the same error each time.

Claude Sonnet 5.6 rejects a thinking type of `"disabled"` or `"between_tools"` at every effort level, so changing the level alone cannot clear the error. The fix has two parts. Remove the `thinking` field, which is named `Thinking` in the Go and C# SDKs. Then start with `low` effort, since effort is the setting that controls how much this model thinks. The Messages API request body becomes:

```json
{
  "model": "claude-sonnet-5-6",
  "max_tokens": 4096,
  "messages": [{"role": "user", "content": "Fix the punctuation in these subtitles: ..."}],
  "output_config": {"effort": "low"}
}
```